A high-volume law clinic may want finished work product from Anthropic's legal-clinic plugin, leaving students to review and edit it. The plugin's setup interview describes that arrangement as fastest but least pedagogical. Another arrangement has the skill lay out a structure, lets students supply the substance, and follows with feedback from the skill. On the plugin's pedagogy dial, set during `/legal-clinic:cold-start-interview`, the first is called Assist and the second is Guide, the default.